**What does my client send back after a custom tool call?**

*I'm writing the event handler for a Claude Managed Agents client. An `agent.custom_tool_use` event arrives. Do I always run the tool and return the output right away?*

Only when the server allowed the call. Check `evaluated_permission` on the event, which holds the server's decision under the tool's `permission_policy`.

- **Allow:** run the tool and send `user.custom_tool_result`.
- **Ask:** answer first with `user.tool_confirmation`, naming the event id. If that confirmation allowed the call, run the tool and send `user.custom_tool_result` for the same id. If it did not, leave the tool unrun.

A third outcome, deny, means the client does not run the tool at all. Custom tools and their policies are defined on `POST /v1/agents`, which is in beta and requires the header value `managed-agents-2026-04-01`.